Storage destination deletion can't be undone. In Enterprise Frontier Safeguards (EFS, in beta), it ends Anthropic's use of a customer-owned Amazon S3 bucket that shows as **Draining**, meaning a workspace used the bucket before and none uses it now. Claude Platform permits the delete only if Anthropic's records show that your organization uses Claude for internal tools alone. Claude Platform on AWS doesn't permit it once a workspace has used the destination.